Creating, reading, updating, deleting and listing Zoom Phone sites are five API endpoints with five different granular OAuth scopes. The Zoom plugin's `granular-scopes.md`, in Anthropic's knowledge-work-plugins repository, shows each scope only with a suffix of `:admin` or `:master`. In the order create, get details, update details, delete and list, the `:master` versions are:

```
phone:write:site:master
phone:read:site:master
phone:update:site:master
phone:delete:site:master
phone:read:list_sites:master
```

Replacing `:master` with `:admin` gives the other listed form of each.